**Q: How do I turn thinking off on Opus 5.6? Some of my requests are trivial.**

A: You can't switch it off. Claude Opus 5.6 (`claude-opus-5-6`) uses adaptive thinking, in which the model decides how much to think, and on this model it is always on.

What you do control is depth. The effort parameter steers how much thinking Claude Opus 5.6 does, so it's the setting to adjust when some requests need less deliberation than others. A Claude API request that doesn't set effort runs at the default of `medium`. Thinking effort is also one of the factors behind actual latency, along with prompt length and output length, so it's worth setting deliberately for your simple requests.